Stopping a trial's intervention differs from leaving the trial. A participant who discontinues the intervention no longer receives it but remains in follow-up, whereas one who withdraws from the study ends all participation. A protocol can treat the first case in subsection 7.1 and the second in 7.2, and that is the layout of the three-subsection, 80-line-target Section 7, Study Intervention Discontinuation and Participant Discontinuation/Withdrawal, which Claude generates under the clinical-trial-protocol skill in Anthropic's GitHub repository anthropics/healthcare.